**Read, modify, and resend a Claude Tag domain entry**

A script that fetches a Bundle's allow or block rule with `GET /domains/{domain_id}`, edits it, and posts it back can't reuse the whole response as the update body. The response includes extras such as `id`, `bundle_id`, `read_only`, and timestamps, while the update should contain just `match` and `action`. One nested field also has to be removed, since the beta Claude Tag API for Claude Enterprise organizations has no way to set it: `match.condition`, the entry's CEL condition.